**Q: In the Expert Discernment exercise, I've evaluated Claude's three explanations and picked a favorite. Am I done?**

Not yet. The Expert Discernment exercise in Claude Academy's AI Fluency Framework Foundations course follows the evaluation with a feedback and refinement step that has three parts. Identify the strongest explanation and tell Claude specifically why it is effective. Identify the weakest explanation and give specific feedback on what makes it problematic. Then work with Claude to create an improved version that addresses the issues you found. Both pieces of feedback are meant to be specific, so give Claude your reasons along with your ranking.